**Experienced with Claude, new to preserved thinking. Mid-session I want to add one tool. Do I have options besides breaking the reasoning in my kept turns?**

Two. The first is to leave the `system` and `tools` parameters untouched and append the change to `messages`. That works for adding an instruction or changing the available tools.

The second applies when the parameters themselves must change. Compact the whole conversation (Claude API beta header `compact-2026-09-04`) so that no turns are kept after the compaction block, then send the new `system` or `tools` on the next request. With nothing kept, no kept thinking can be invalidated. Make the change after the compaction request, not on it, because that request also checks the thinking blocks it carries and can fail if `system` or `tools` differ.